A developer at a logistics company reaches Claude through Amazon Bedrock, yet the Claude panel in his editor greets him with a screen asking for an Anthropic login that he doesn't have.

Claude Code connects directly to Anthropic's API by default. Pointing the Claude Code extension for VS Code at Amazon Bedrock, Google Cloud's Agent Platform, or Microsoft Foundry takes three steps:

1. Turn off the sign-in screen. Search VS Code's settings for `claudeCode.disableLoginPrompt` and check the box for **Disable Login Prompt**.
2. Set up the provider by following the guide for it, in his case the Amazon Bedrock guide.
3. Save the environment variables from that guide in the `env` block of `~/.claude/settings.json`, which the extension and the Claude Code CLI both draw on.

On these providers, features that need a claude.ai account, such as voice dictation, aren't available.